**Shutting down the MCP session after a failure**

A failed connection or a failed chat loop should still lead to cleanup, and cleanup should always cancel the Model Context Protocol (MCP) session. While one session is active, a client should not launch another server. In Rust, running cleanup before propagating the earlier result achieves the first goal, as below. These points are the resource-management best practices for the Rust client in the MCP "Build an MCP client" tutorial.

```rust
let cleanup_result = client.cleanup().await;

result?;
cleanup_result?;
```